**I'm writing the allowlist of reasons a `cmek_preserve` or `anthropic_access` event may legitimately have no log index. How long does the list need to be?**

Two items cover it. The Compliance API Activity Feed serves these Access Transparency events without `transparency_log_leaf_index`, their position in the transparency log (beta), only when one of the following applies:

1. Your organization was not enrolled in Access Transparency at the time. That means the period before enrollment, or a gap between an un-enrollment and a later re-enrollment.
2. The event was recorded before your organization's log was created. An organization that enrolled before the transparency log was introduced has earlier history in this category.

To apply the list, compare each index-less event's date with your enrollment periods and with the creation of your log. An event that fits neither item is not expected to lack an index.